What you pay for Claude on Google's Agent Platform partly follows from your choice among global, multi-region, and regional endpoints. On Claude 4.5 and later models, the multi-region and regional types cost 10 percent more than global. The invoice for Claude Models on Google Cloud (Google managed) comes from Google Cloud. If you need more quota, Google Cloud is again the party in charge, and the steps for requesting an increase are on its "Quotas for Anthropic Claude models" page.